Priya leads a five-person team whose pull requests go through Code Review, the Claude Code feature that comments on pull requests. Every morning she resolves the same clutter by hand: minor remarks and comments on files that a build script produced. Meanwhile, a rule her team agreed on months ago never comes up in a review.

All three problems have the same fix, which is to commit instructions to the repository. Code Review takes them from `CLAUDE.md`, the project instructions Claude Code reads for every task, and it also reads `AGENTS.md` files. It takes them as well from `REVIEW.md`, a file of instructions for reviews alone. Priya adds a `REVIEW.md` at the repository root that caps the minor comments, excludes the generated files and states her team's rule. She merges it and then protects the default branch.